# Worked example: rewinding a finished refactor in TypeScript

A developer wants to let an agent refactor an authentication module with the TypeScript Claude Agent SDK, read the result, and then discard it. File checkpointing handles this in three steps: enable it, capture a checkpoint UUID, and call `rewindFiles()`.

The rewind happens after the stream ends, so the program also saves the session ID. That ID could be omitted if the rewind were called immediately while messages were still being processed.

```typescript
import { query } from "@anthropic-ai/claude-agent-sdk";

async function main() {
  const opts = {
    enableFileCheckpointing: true,
    permissionMode: "acceptEdits" as const,
    extraArgs: { "replay-user-messages": null }
  };
  const response = query({ prompt: "Refactor the authentication module", options: opts });

  let checkpointId: string | undefined;
  let sessionId: string | undefined;

  try {
    for await (const message of response) {
      if (message.type === "user" && message.uuid && !checkpointId) {
        checkpointId = message.uuid;
      }
      if ("session_id" in message && !sessionId) {
        sessionId = message.session_id;
      }
    }
  } catch (error) {
    console.error(`Session ended with an error: ${error}`);
  }

  if (checkpointId && sessionId) {
    const rewindQuery = query({ prompt: "", options: { ...opts, resume: sessionId } });
    for await (const msg of rewindQuery) {
      await rewindQuery.rewindFiles(checkpointId);
      break;
    }
  }
}

main();
```

Setting `permissionMode` to `acceptEdits` lets the agent's file edits through with no approval prompt. The try/catch matters because a single-shot `query()` throws once it has yielded an error result. When the failure is an error result, both IDs are already saved and the rewind can proceed. A connection or process failure yields no result message at all. The second query reuses `opts`, adds `resume`, and breaks out of its loop right after the restore.